**Picking the right log for your question**

Did Anthropic accept the connect token? Did the TLS handshake succeed? What status did your MCP server send back? On a Claude Enterprise MCP tunnel, the token question is answered by the tunnel client's log, named `tunnel-client`. The handshake and status questions are answered by the proxy's log, named `mcp-proxy`. Between them, and with only a few commands per install, you can tell whether the connection, the certificate, or your MCP server caused a failure. Research preview tunnels running a release older than 3.0.0 can't be checked this way.